A partial scope list isn't enough when a Google administrator limits the Claude Console app of Claude Models on Google Cloud (Anthropic managed) to named scopes, because the app can't request a scope that was left off. The list must hold everything the Console asks for:

```text
openid
email
https://www.googleapis.com/auth/claude.api
```

The `email` scope can also appear as `https://www.googleapis.com/auth/userinfo.email`. The **Access to Google data** option that works this way is **Specific Google data**.